The second priority that Anthropic's 2026 Agentic Coding Trends Report sets for organizations planning 2026 is scaling human-agent oversight, that is, people's supervision of the AI agents that write code. The method it names is AI-automated review systems, and their purpose is to focus human attention where it matters most. The report lists this among four areas that it says demand immediate attention.